**The setup access token**

The setup access token is the bearer token a connector's token endpoint issues, with the `ema_issuer:manage` scope, during express admin setup for Enterprise Managed Auth on Claude Team and Enterprise plans. Claude presents it once, on the `PUT` that sends the trusted issuer URL to the `ema_setup_endpoint`, and doesn't store it afterward. The token response that carries it includes no refresh token.